`status`, in a `request completed` line from a Claude Enterprise MCP tunnel's proxy (`mcp-proxy`), holds your MCP server's response. Pick the line whose `request_host` is the connector's hostname. A `200` or `202` at the time of the test request means the tunnel works. A `401` before sign-in is normal. Any other status for the call, or no line at all, means the next task is finding where the request failed.